Kite festival organizers want a helper that checks conditions in host cities around the world. Their Python developer has three sample lookups ready but isn't sure where in the request they belong.

With the Claude Python SDK, they go in `input_examples`, inside the tool's own entry in `tools`:

```python
client = anthropic.Anthropic()

response = client.messages.create(
    model="claude-opus-5-6",
    max_tokens=1024,
    tools=[{
        "name": "get_weather",
        "description": "Get the current weather in a given location",
        "input_schema": {
            "type": "object",
            "properties": {
                "location": {"type": "string"},
                "unit": {"type": "string", "enum": ["celsius", "fahrenheit"]},
            },
            "required": ["location"],
        },
        "input_examples": [
            {"location": "San Francisco, CA", "unit": "fahrenheit"},
            {"location": "Tokyo, Japan", "unit": "celsius"},
            {"location": "New York, NY"},
        ],
    }],
    messages=[{"role": "user", "content": "What's the weather like in Tokyo?"}],
)
```

The field sits beside `name`, `description` and `input_schema`. The New York sample leaves out `unit` and is still valid, because `required` lists only `location`. Together the three samples show Claude Opus 5.6 both allowed units and a call that omits the optional parameter.